An administrator who wants Claude Code terminal sessions to auto-connect to Remote Control has two routes, and they treat developers' choices differently. To override even developers who set **Enable Remote Control for all sessions** to `off`, use an MDM policy or a managed settings file that Claude Code applies. To respect an `off` choice and have Claude Code ask undecided developers first, use server-managed settings alone, which needs Claude Code v2.1.339 or later. Either way the value is `"remoteControlAtStartup": true`. A repository can still opt out, because `false` in project or local settings wins over a managed `true`.